**`./workshop breakout`**

`./workshop breakout <name>` is the command that runs an agent in the anthropics/agent-sdk-workshop repository when that agent is documented with the `extend/_template` README, the repository's outline for describing a new workshop agent. The template shows it under the heading "How to run", with `<name>` as a placeholder for the agent being started.

```bash
./workshop breakout <name>
```